The compaction span, `anthropic.compaction`, is the wrong place to query a compaction's model or token usage after the December 16, 2026 change to Claude API tracing. On that date, tracing began covering compactions in Claude Managed Agents sessions, and those two values were recorded on the spans for the compaction's model requests. Update any query that reads them from the compaction span.